Project managers at an IT services firm keep two windows open during kickoff calls: a one-page diagram that is too sparse to answer questions, and a long playbook that is too slow to search. Their lead, Hana, wants the overview and the detail in one place.

In an interactive process flowchart created by Claude, each phase can be a clickable card that reveals the detailed documentation behind it. Hana uploads the playbook and asks Claude for an interactive chart of the process. Clicking a phase card can then show:

- the full process overview and qualification criteria
- key activities and deliverables
- common issues and success factors
- timeline and resource requirements

A project manager on a call can follow the overall flow and open a single phase when a customer asks how long it takes or what it delivers.